On a sprint board for a warehouse stock-lookup assistant sits a ticket: write a scheduled job that copies the cluster's public signing keys to Anthropic. The assistant runs on EKS and calls the Claude API with its pod identity.

That ticket can most likely be closed. Workload Identity Federation (WIF) has a default key source called `discovery`, in which Anthropic retrieves the issuer's key set (JWKS) itself by way of the provider's OIDC discovery document. Most managed identity providers support this mode, including EKS, GKE, Cloud Run, GitHub Actions and Entra ID.

The condition is that the provider serves a standard OIDC discovery document on the public internet. When registering the federation issuer, the team uses this `jwks` value:

```json
{ "type": "discovery" }
```

A provider without a public discovery document needs one of the other modes, `explicit_url` or `inline`.